**Decision guide: does SAP MDK Server match your task?**

These questions help a developer judge whether SAP MDK Server, a plugin in the Claude marketplace, is relevant to the work at hand.

*Which kind of application are you working on?* The plugin is aimed at applications made with SAP Mobile Development Kit, abbreviated MDK. Its listing describes it for MDK development and names no other kind of application.

*Are you creating an application or changing one?* Either case fits. According to the listing, the plugin lets you "Build and modify MDK applications with AI assistance."

*Is your task among the ones listed?* Setting up the starting structure of a project corresponds to project scaffolding. Consulting a schema corresponds to schema lookups. Checking an action falls under action validation, and changing a rule falls under rule editing. Those four areas are the ones the listing names.

*What are you installing?* SAP MDK Server is a server for the Model Context Protocol (MCP), made for AI-assisted MDK development. Its marketplace page includes a "View source" link for anyone who wants to read the plugin's source first.